A SKILL.md file, Anthropic said in March 2026, was at that time essentially an implementation plan: detailed instructions telling Claude how to do something. Anthropic suggested that as models improve, the line between "skill" and "specification" may blur, and a natural-language description of what the skill should do may be enough, with the model figuring out the rest. It called the skill-creator eval framework a step in that direction, because evals already describe the "what," and that description may eventually be the skill itself.